**What stops one company from filling all the leadership seats in the Model Context Protocol's Governance Working Group?**

A rule that the charter calls the org-diversity invariant: no more than 2 Leads may come from any single organisation. The MCP Governance Working Group also measures itself against the rule. One of its six-month success criteria (by 2027 Q2, assuming charter approval in November 2026) is that the invariant is maintained throughout the term. That wording makes it a continuing condition. The rule is enforced when Leads are selected, and it must then keep holding for the whole term for this criterion to be met.